# Migration notes: web tools after a move to a self-hosted sandbox

Teams that move a Claude Managed Agents (beta) workload from a `limited` cloud environment to a self-hosted sandbox lose one layer of control over `web_search` and `web_fetch`. A self-hosted sandbox does not limit these tools, and neither does an `unrestricted` cloud environment. The tools run on Anthropic's servers, so your firewall has no effect on them. The controls that remain are described below.

**The tools' own allowlists.** Both tools should carry `allowed_domains` (`allowedDomains` in Java and PHP, `AllowedDomains` in C# and Go), whatever the environment type. The two lists serve different purposes:

| Tool | What to list | Why | Limit |
| --- | --- | --- | --- |
| `web_fetch` | Only the sites the agent needs | A fetched URL can carry data to its destination, which makes this list a security control | Listed sites can still receive data |
| `web_search` | Sites you trust to be accurate | Results contain page text, so the list decides whose text reaches the agent | The query still reaches the search provider |

**Organization settings.** On the Capabilities page of the Claude Console, an administrator can disable either tool or restrict its domains, and sessions are subject to those choices. Where domain restrictions exist, a fetched URL or search result has to satisfy them and the tool's own lists. Where a tool is disabled, the session keeps running and the agent's calls to it come back as error results.

**Not a substitute: `blocked_domains`.** It can be tempting to replace the lost host list with a denylist of known bad sites. Such a list covers the named hosts and their subdomains only. An archive, cache, mirror, or unlisted related domain can still serve identical content, so a denylist should not carry a security requirement.